Imagine a rule meant for one ticket-reading agent but written broadly enough to match several: on self-hosted Claude Managed Agents, the other agents get in too. Meanwhile, a colleague who can message the ticket agent's sessions, or start new ones, is using the agent's access. And since the default lets any caller holding a server role create agents and vaults, such a caller decides the scope. That's why, under beta workload authorization grants (per-agent OAuth access tokens), the authorization server is the party that bounds what an agent can reach.